**What counts as an "artifact" worth surfacing when I hill-climb a Claude app on an eval? Everything on disk?**

The target is the visual or structured material your flow consumes or produces. In the `/claude-api hillclimb` loop that means input images or PDFs, computer-use screenshots, generated HTML, SVG or plots, and files the model wrote. A person reviewing a case should be able to look at the content itself, since a bare filename shows them nothing about it. The full viewer renders these items in the Transcripts tab. Without the full viewer, the reviewer opens each one from the path that the runner recorded in an `attachments` entry.